**Claude asks for the package list and to wait, in one response**

Tests are running in the background, and a single Claude Messages API response calls both `list_packages` and `wait`. The package list is ready immediately. If the async tool loop paused for the tests, that list would reach Claude late. The loop therefore replies to both calls without pausing. This applies to any tool paired with `wait`, since a pause would postpone that tool's first result. The step being skipped is the hold, in which a wait call stays unanswered until a running call finishes or a time limit passes.